The bare `Not found` response of the Claude Compliance API has special cases in which the usual key check is the wrong step. A flagged message read authenticates with an access token for flagged messages instead of a key. Claude Platform on AWS and Claude Models on Google Cloud (Anthropic managed) use the platform's credentials instead of a key. On the transparency log endpoints, a valid key can receive this 404 when no log exists that the key can read.